**Will my spend-limit key from the marketing org manage engineering's limits too?** *Both are Claude Enterprise organizations under one parent, so I figured admin keys were company-wide.*

They generally aren't. Most scopes on an Enterprise Admin API key act only on the organization in which the key was created, so a key made in the marketing organization with `write:spend_limits` works on that organization alone. Sharing a parent organization doesn't widen it. Three kinds of scope can reach further:

* Compliance API scopes
* The group scopes, `read:rbac_groups` and `write:rbac_groups`
* The audit scope, `read:org_audit`

Even these have their own conditions. For instance, a new key with `read:org_audit` still reaches only the organization it is created in.